**Q: How do I see all the workspaces in my organization through the Claude API, and how do I add one?**

Both operations belong to the Workspaces API on the Claude platform, documented at platform.claude.com, and both use the same path. The HTTP method decides which one you get:

```
GET  /v1/organizations/workspaces
POST /v1/organizations/workspaces
```

A GET request to `/v1/organizations/workspaces` is the List Workspaces operation, which lists the organization's workspaces. A POST request to `/v1/organizations/workspaces` is the Create Workspace operation, which creates a new one. Neither path contains a workspace ID, unlike the Get, Update and Archive operations, which each include `{workspace_id}` in the path.